**Adding a GitHub secret for Claude Code Action**

A GitHub secret for the Claude Code Action is a named value stored in the repository's settings and read by the workflow. The setup guide in anthropics/claude-code-action gives this sequence for creating one:

1. Go to the repository's Settings.
2. Click "Secrets and variables" → "Actions".
3. Click "New repository secret".
4. Enter the secret's name and value.
5. Click "Add secret".